Sometimes a user of the Claude Platform `ant` CLI needs one result from a second workspace, such as a model list, while keeping `default` as the active profile for everything afterward. Running `ant profile activate` is unnecessary here. Given a signed-in profile called `other-ws`, prefix the command with a variable, as in `ANTHROPIC_PROFILE=other-ws ant models list`, or name the profile with a flag, as in `ant --profile other-ws models list`.